A summer intern reviewing a pitch deck finds no arithmetic mistakes, yet several things bother him. One slide says the target is "doing great," the same metric goes by two names, and a bar chart has no source line. He isn't sure how hard to push on any of them.

The ib-check-deck skill in the Pitch Agent plugin of Anthropic's anthropics/financial-services repository places findings like these at its middle severity level, Important, which means that they should be fixed. The level covers four kinds of issue:

- Casual/informal language
- Vague claims without specificity
- Terminology inconsistency
- Missing chart sources

The "doing great" line is both casual and vague, the doubly named metric is a terminology inconsistency, and the bar chart lacks its source. Important sits below Critical, which must be fixed before client delivery, and above Minor, which covers polish items.